Splitting vulnerability discovery into stages is one design shown in the Claude Cookbooks. Finding bugs, triaging them and reporting them are each handled by their own `query()` call, chained together and emitting schema-conformant JSON. The threat model, saved as `THREAT_MODEL.md`, is produced differently: a `ClaudeSDKClient` session bootstraps and then interviews. The Claude Agent SDK recipe built this way is number 06, the Vulnerability Detection Agent.